Resumable Messages on Amazon Bedrock is a beta offering that lets a later request continue a stopped Claude turn with a resumption token. AWS GovCloud does not have it. On `bedrock-runtime`, the feature works through the InvokeModel API only, and InvokeModel can be used with or without streaming. The Converse API is not a supported route. Requests on Bedrock must send the beta header `resumption-2026-10-08`.